**`new Client(authToken: $token)` in the PHP SDK**

`authToken` is the argument of the PHP SDK's `Anthropic\Client` that supplies an authentication token for the Claude API. In the release for API version `2026-10-21`, a single passed credential is the one used, and none is read from the environment or from a profile on disk. Even with `ANTHROPIC_API_KEY` set, the client below sends only the token. Earlier versions sent the environment's key along with it.

```php
// ANTHROPIC_API_KEY is set in the environment
$client = new Client(authToken: $token); // sends the token only
```